**Are the on-call Bundle and a channel's own Bundle both just read-only in the Claude Tag API?**

Only the first one fits that description. The on-call Bundle, which claude.ai attaches as part of an on-call setup, can be listed and read through the Claude Tag API (beta, Claude Enterprise only). Trying to change its contents returns `400` with `bundle_on_call`.

A channel's own Bundle isn't readable at all. Claude Tag creates it for a channel, and it belongs to the Bundles that Claude Tag manages for itself. The API leaves those out of its list, and requests for them return `404`. People change a channel's own Bundle in claude.ai.